**Q: I'm new to connectors. How do I get Belvo working with Claude, and am I stuck with it afterward?**

Setup has two steps. First, add Belvo as a connector in Claude; the Belvo MCP page in the Claude marketplace has an "Add to Claude" link. Second, link your first data source, such as a bank account in Brazil or IMSS records in Mexico. Belvo's listing says that you can connect in minutes. You aren't locked in afterward. The listing states that you decide what to connect and that you can disconnect anytime, so both the choice of sources and the decision to stop stay with you.